A 403 is what an agent gets when it tries to create or update a FHIR resource without having given `connect()` a write scope like `user/*.cruds`. The tools concerned, `create_resource(type, body)` and `update_resource(type, id, body)`, carry the `destructiveHint` annotation and are the only write tools against the FHIR server in mcp-server-fhir (anthropics/healthcare). Deleting resources is not supported, nor is `$export` bulk export, and reading is limited to per-resource calls under the clinician's own authorization. The experimental project warns against using these writes on a production electronic health record system.